**`POST /v1/files` in the Claude API**

`POST /v1/files` is the Claude API endpoint called Upload File. A client sends it a request body encoded as `multipart/form-data`, and that body carries the file to be stored. When the call succeeds, the endpoint answers with a `FileMetadata` object, which describes the stored file. Three things have to match for a request to reach this operation as documented: the HTTP method `POST`, the path `/v1/files`, and the form-data encoding of the body.

```
POST /v1/files
Content-Type: multipart/form-data
```